**When Claude Desktop's sandbox policy is ignored in a Code session**

An administrator may configure the sandbox in Claude Desktop on third-party (3P) and find that Code sessions, the embedded Claude Code interface, disregard it while still using the configured provider and models. One cause is that Claude Code has found another administrator policy, and its default is then to drop Claude Desktop's managed policy values. Sessions receiving `code` settings from a Claude apps gateway are exempt from this default. That other policy is Claude Code's own managed settings, for example a `managed-settings.json` file or a Windows registry policy.